A client service associate at an SEC-registered advisory firm drafts an email telling a dozen existing clients about a new advisory service, and assumes it is ordinary correspondence. The SEC compliance checklist in Anthropic's Claude for Financial Advisors plugin, dated July 2026, points the other way. Under Rule 206(4)-1, the Marketing Rule, a communication is an advertisement when two things hold. It directly or indirectly offers advisory services to prospective clients or private fund investors, or offers new or additional advisory services to current clients or private fund investors. It also goes to more than one person. Her email meets both conditions. The checklist names another route to the same status: any compensated testimonial or endorsement is an advertisement, whether the compensation is cash or non-cash.